**Q: Code generation on Claude Sonnet 4.6 feels slower than I expected, and my request has only a model, messages and `max_tokens`. What am I missing?**

Likely an effort level. Effort controls how many tokens Claude spends, and Claude Sonnet 4.6 defaults to `high`. Set it explicitly to avoid unexpected latency. The recommended level for this model is `medium`, the best balance of speed, cost and performance for most applications, including code generation, agentic coding and tool-heavy workflows. A Python example:

```python
client = anthropic.Anthropic()

response = client.messages.create(
    model="claude-sonnet-4-6",
    max_tokens=4096,
    messages=[{"role": "user", "content": "Write a function that merges two sorted lists"}],
    output_config={"effort": "medium"},
)
```